**Q: I've set up the Vertex and Bedrock clients in PHP with `fromEnvironment()`. Same pattern for Microsoft Foundry?**

Foundry uses a different setup method. In the Anthropic PHP SDK, the class for Microsoft Foundry is `Anthropic\Foundry\Client`, and you create it with the static method `::withCredentials()`.

The way to build a client varies by platform in this SDK. `Anthropic\Vertex\Client`, for Claude Models on Google Cloud (Google managed), uses `::fromEnvironment()`. `Anthropic\Bedrock\Client`, for Amazon Bedrock through `bedrock-runtime`, accepts either `::fromEnvironment()` or `::withCredentials()`. For Foundry, call `Anthropic\Foundry\Client::withCredentials()` in the place where your other integrations call `::fromEnvironment()`.